If a Model Context Protocol (MCP) server running over the stdio transport is still alive a reasonable time after the client closed its input, the client ends it by force, and the tool depends on the operating system. Windows lacks POSIX signals, so specification version 2026-07-28 points clients there to Job Objects or `TerminateProcess`. A POSIX client typically begins with `SIGTERM` and moves up to `SIGKILL`.